# Paste it or save it to a file? A decision guide for Claude Code input

You have an error trace, a log or a source file to show Claude in Claude Code. The size of the content and your terminal decide how to hand it over.

**A short snippet: paste it.** Claude Code collapses a paste only when it exceeds 800 characters or three lines, so a one-line error message under that length stays below both thresholds.

**A moderate block: paste it and expect a placeholder.** Past either limit, the input box shows something like `[Pasted text #1 +120 lines]` in place of the text. Nothing is lost, because submitting sends everything behind the placeholder. Claude Code also marks that content for Claude as pasted from elsewhere rather than typed by you. Don't count on the mark in every case, since pastes can reach Claude unmarked, for example in the first session after you install.

**An entire file or a long log: write it to a file.** Save the content and ask Claude to read it:

```
Read build.log and tell me why the build failed.
```

This has two benefits. The conversation transcript stays readable, and Claude can refer to the file by its path in later turns.

**A very large input in the VS Code integrated terminal: use a file.** That terminal can drop characters from very large pastes before they reach Claude Code, so the text that arrives may be incomplete.